The cost dashboard for a bike shop chain's support chat has one hard-coded constant for the discount on repeated input. It was set when the chat launched on the Claude API. The team is now considering a different Claude model, and the dashboard projects the same discount for it.

The constant stands in for the cache-read rate of prompt caching: the price charged for input that has already been cached. That rate is a small fraction of the base input price, but it differs by model, and no single figure holds for all of them.

The fix is to replace the constant with one entry per model, each taken from Anthropic's current Pricing page. To estimate caching savings, the team takes the input that is shared and byte-stable across requests and re-bills it at the cache-read rate of the model in use. Unique per-request payload can never cache.